The only lawyer at a software startup handles disputes, contracts and privacy questions alike. He has already described his company once while configuring a litigation tool, and he does not want to type the same background again for the next legal tool he installs.

He can reuse what he wrote. The Litigation Counsel Plugin (litigation-legal) in Anthropic's claude-for-legal repository stores its practice profile, the house-level file that every skill reads first, at `~/.claude/plugins/config/claude-for-legal/litigation-legal/CLAUDE.md`. By convention the first section of that file has this heading:

```
## Company profile
```

Anyone who runs other `-legal` plugins from claude-for-legal can copy this section across instead of re-entering the same context. He opens the litigation profile, copies the `## Company profile` section from the top, and pastes it into the other plugin's profile.